A smaller context window, a lower-cost model, and included usage spent first all help control what a Claude subscriber pays after passing plan limits. Fresh chats for new topics keep context small, and project knowledge can store often-referenced documents so they aren't uploaded repeatedly. For most tasks, the most recent Sonnet model or the most efficient Haiku model costs less per token than Opus models. On plans with a session limit, intensive sessions can be scheduled around five-hour windows. Together with a conservative initial spending cap, these practices make usage credits on Pro, Max, and Ultra cost-effective.